# What the orchestrating model is told, and what stays hidden from it

When debugging an agent, it helps to know which harness events leave a trace in the conversation. This inventory covers Anthropic's Python orchestration-mode example for the Claude API. The mode is a session switch for default fan-out to subagents, announced through mid-conversation system messages on the models and platforms that support them.

## Events the model sees

- **Too many subtasks.** A `Workflow` tool call is cut to `MAX_TOTAL_SUBTASKS` entries, and the tool result then opens with "(note: N subtasks beyond MAX_TOTAL_SUBTASKS=... were not run; rerun them in a follow-up Workflow call)".
- **An announced mode switched off.** `set_mode(False)` marks an exit as pending, and the `MODE_EXIT` notice goes out with the following user turn. The method itself makes no API call.

## Events the model does not see

- **An off-then-on toggle between turns.** `set_mode(True)` cancels the pending exit, so the conversation shows an uninterrupted mode.
- **A mode disabled before its first announcement.** No exit notice is queued, since the model was never told the mode was on.
- **Waiting for a worker.** `MAX_CONCURRENT` is the thread pool's `max_workers`. Subtasks above that number wait and then run, with no note.
- **Input repair.** `normalize_subtasks` turns a JSON-encoded array in a string, a newline-separated list, or a single non-JSON line into a proper list without comment.
- **Discarded entries.** Blank strings and non-string items vanish during normalization. The overflow count is computed afterward, as `len(all_subtasks) - len(subtasks)`, so it excludes them. Input that is still not a list after parsing becomes `[]`, and only that empty outcome surfaces, as a Workflow error.